**Worked example: reading a Retrieve a Message Batch response**

Suppose you have retrieved a batch through the Claude API's Message Batches API and received HTTP 200 with this body, which is Anthropic's example response:

```json
{
  "id": "msgbatch_013Zva2CMHLNnXjNJJKqJ2EF",
  "archived_at": "2024-08-20T18:37:24.100435Z",
  "cancel_initiated_at": "2024-08-20T18:37:24.100435Z",
  "created_at": "2024-08-20T18:37:24.100435Z",
  "ended_at": "2024-08-20T18:37:24.100435Z",
  "expires_at": "2024-08-20T18:37:24.100435Z",
  "processing_status": "in_progress",
  "request_counts": {
    "canceled": 10,
    "errored": 30,
    "expired": 10,
    "processing": 100,
    "succeeded": 50
  },
  "results_url": "https://api.anthropic.com/v1/messages/batches/msgbatch_013Zva2CMHLNnXjNJJKqJ2EF/results",
  "type": "message_batch"
}
```

*What is this object?* The `type` field says `"message_batch"`, and `id` names the batch as `msgbatch_013Zva2CMHLNnXjNJJKqJ2EF`. That ID is the kind of string that goes into the `message_batch_id` path parameter of `GET /v1/messages/batches/{message_batch_id}`.

*What is its status?* The `processing_status` field reads `"in_progress"`.

*How do the counts break down?* The `request_counts` object has five numeric entries. Here `processing` is 100, `succeeded` is 50, `errored` is 30, and `canceled` and `expired` are 10 each.

*Which times are given?* Five fields hold timestamps: `archived_at`, `cancel_initiated_at`, `created_at`, `ended_at` and `expires_at`. This example uses the same value for all of them.

*Where are the results?* None of the fields above contains them. To access the results of the Message Batch, make a request to the address in `results_url`, which in this example follows the form `https://api.anthropic.com/v1/messages/batches/{message_batch_id}/results`.